SEP-2149, the Model Context Protocol (MCP) group governance SEP created 2025-01-15, grandfathered in the Working Groups and Interest Groups that existed when it was accepted. Those groups were recognized as valid and did not need to re-apply through the formation process defined in its Section 1.9. The recognition came with one obligation: each existing group had to create a charter conforming to the template in Part 2 of the SEP within 8 weeks of acceptance.